Most Claude Managed Agents webhook handlers respond to a delivery by fetching the resource it names. That step has to be skipped once the resource is gone, because nothing remains to retrieve and the notification is the last word. Seven `data.type` values fall in this group: `agent.deleted`, `deployment.deleted`, `environment.deleted`, `memory_store.deleted`, `session.deleted`, `vault.deleted` and `vault_credential.deleted`. For these, act on the event directly and return any 2xx status to acknowledge it.